SKILL.md is always loaded when its skill triggers. The skill-development skill in Anthropic's plugin-dev plugin for Claude Code says this file should contain core concepts and overview, essential procedures and workflows, quick reference tables, pointers to references/examples/scripts, and the most common use cases. Its length should stay under 3,000 words, with 1,500-2,000 words as the ideal.